`source.built_in` and `source.custom` are nested read-only attributes of the `anthropic_beta_rbac_role` data source in the Anthropic Terraform provider. The first marks an RBAC (role-based access control) Role that Anthropic provisions, one that the organization's administrators cannot change or delete. The second marks a role that those administrators can both change and delete.

```
- `built_in` (Attributes) Anthropic provisions the RBAC Role, and the organization's administrators cannot change or delete it.
- `custom` (Attributes) The organization's administrators can change and delete the RBAC Role.
```